"P0 vs. FYI" is what the `cold-start-interview` skill of Anthropic's product-legal plugin (claude-for-legal repository) calls the key question of Part 2, its review-process part. A P0 is a launch blocker, while an FYI is something that does not stop the launch. Claude is told to ask for three things: an example of something counsel blocked a launch over, an example of something that looked scary but where counsel said "ship it," and the thing product managers keep asking about that is almost never a problem.